**A Claude stream on Amazon Bedrock ends with an unexplained error**

When a structured outputs stream on Amazon Bedrock terminates with an error and no cause, a schema mismatch is one possible explanation, since that error might not give the reason. Without streaming, Bedrock answers with a 400 error, and for JSON outputs the message says "the response could not be completed to match the schema." These errors take the place of what the Claude API returns for models later than Claude 5.5: a 200 response whose stop reason is `schema_enforcement_failed`.